Debugging a prompt cache miss on the Claude API can take several rounds, since cache diagnostics reports only the first spot where a request departs from the previous one. A second difference can stay invisible until that first cause is corrected. The cause arrives as one of six strings: `model_changed`, `system_changed`, `tools_changed`, `messages_changed`, `previous_message_not_found` or `unavailable`. That string is the discriminator of the union in the response's `diagnostics` field, and code reads it from `cache_miss_reason.type`.